CloudFormation and Terraform are the single-file routes for setting up customer-owned storage on Amazon S3, a feature of Enterprise Frontier Safeguards (EFS, in beta) that holds a Claude workspace's Sealed Safety Data in your own cloud account. With either tool, one setup file creates the full set of resources in your AWS account: the bucket, a KMS key, and the IAM roles that give Anthropic access to the bucket. A team that uses its own tooling creates each of those resources separately.